**Design note: subagent and hook scheduling in Claude Code 2.1.302**

Claude Code 2.1.302 (October 16, 2026) changed three defaults that govern how work runs side by side. Two of them brought other surfaces in line with the terminal.

**Fork subagents.** A subagent requested with `subagent_type: "fork"` was already on by default in the terminal. The release extended that default.

| Surface | Fork subagents as of 2.1.302 |
|---|---|
| Terminal | On by default, as before |
| `claude -p`, Agent SDK, desktop app, VS Code | On by default |
| `claude mcp serve` | Never offered |

The setting `CLAUDE_CODE_FORK_SUBAGENT=0` switches fork subagents off.

**Background versus foreground.** The release treated two levels differently. Subagents started by the main conversation began always running in the background in the desktop app and VS Code, as in the terminal; previously those two surfaces let Claude choose. One level down, the Agent calls that a subagent makes itself began running in the foreground by default in `claude -p`, the Agent SDK, the desktop app and VS Code. In VS Code, for example, a subagent that the main conversation launches goes to the background, while an Agent call made by that subagent defaults to the foreground.

**Hook concurrency.** Prompt hooks and agent hooks received a cap: no more than 12 for one event run at the same time. Hooks beyond the cap are not dropped. They wait their turn, so 15 such hooks on a single event mean 12 running and 3 waiting.